Six months after joining the Model Context Protocol (MCP) GitHub organization, Hana marked her calendar, assuming that merge rights would arrive on that date. A colleague who joined four months ago hopes to skip the wait because he has shipped a great deal.

The MCP Contributor Ladder, which defines the project's contributor roles, corrects both of them. Its timelines, such as 2-3 months of active participation for Member and 6 months as a Member for Maintainer, are minimums. Advancement is discretionary, so reaching six months satisfies the time requirement for Hana without promoting her. She still has to meet the other Maintainer requirements, be sponsored and be approved.

Her colleague's case would be an exception. An exception requires Core Maintainer approval with a written rationale.